`anthropic-priority-input-tokens-limit` is the first of six Claude API response headers about Priority Tier, the legacy prioritized tier for existing capacity commitments (no longer sold). They appear when a request uses `service_tier="auto"` with a model that has a Priority Tier commitment. Input tokens and output tokens each have a limit, a remaining count and a reset timestamp:

```text
anthropic-priority-input-tokens-limit: 10000
anthropic-priority-input-tokens-remaining: 9618
anthropic-priority-input-tokens-reset: 2025-01-12T23:11:59Z
anthropic-priority-output-tokens-limit: 10000
anthropic-priority-output-tokens-remaining: 6000
anthropic-priority-output-tokens-reset: 2025-01-12T23:12:21Z
```